**Tracking engagements from a Zoom Contact Center web app**

To know which engagement it is handling and to follow changes, a Zoom Contact Center web app goes through four steps. Configuration comes first, through `zoomSdk.config(...)`. Next it fetches current values with `getEngagementContext()` and `getEngagementStatus()`. It then subscribes to the change events:

```
onEngagementContextChange
onEngagementStatusChange
```

State is finally saved with `engagementId` as its key. The sequence is the web app lifecycle order in the Contact Center 5-Minute Preflight Runbook of the Zoom plugin, in Anthropic's knowledge-work-plugins repository.